**We have Claude clients in half a dozen languages and want one retry count everywhere. What's the setting called in each?**

It's a client option, and the spelling follows the language:

| SDK | Option |
| --- | --- |
| TypeScript, PHP | `maxRetries` |
| Java | `.maxRetries()` |
| C# | `MaxRetries` |
| Go | `option.WithMaxRetries()` |
| Rust | `.max_retries()` |
| Other SDKs | `max_retries` |

The value counts retries, not total attempts. By default the SDK retries a failed request up to two times, which makes three attempts in all, including the first. Setting the option to `0` turns retries off. Keep that off-by-one in mind when you standardize: a policy of "five attempts" means a value of `4`.